Reliable, quick generation is the reason to keep a Claude-generated workbook small. In testing by the authors of a Claude Cookbook notebook on financial applications (published October 15, 2025, using `claude-sonnet-5-5`), workbooks of two or three sheets met both goals. That range is a recommendation drawn from their tests, and it applies to Excel files created with Claude Skills, specifically the Excel Skill requested through the beta API as `xlsx`.